After Claude Code runs a code formatter or a `sed` one-liner, Diego types `git status` by hand to see which files moved. He would like a script to be told instead.

Claude Code v2.1.269 or later can record what changed under a Git repository while a Bash command ran and hand it to a `PostToolUse` hook in `tool_response.bashEditDiff`:

```bash
#!/bin/bash
jq -r '.tool_response.bashEditDiff.changedFiles[]?' >> to-review.txt
```

Files that Git ignores and files in submodules aren't listed, and background or read-only commands carry no diff. Recording happens in every permission mode when the `bashEditDiffEnabled` setting turns it on. Otherwise it happens only in auto mode and `bypassPermissions` mode, and only when Claude Code directs Claude to edit files through Bash. The list is best effort and in public beta, suited to finding what to review and not to enforcing policy.